**Q: My lookup tool dumps an entire product catalog document into the conversation when Claude only needs a price field. What's the leaner design? Same question for tables.**

Make the tool narrower. A tool that returns just the page or the fields a task needs keeps the rest of a long document out of Claude's context, so those tokens never add to time to first token. For tabular data, the Claude API's code execution tool lets Claude query a file in a sandbox rather than reading the table in the prompt.

Neither is a guaranteed speedup. Narrower access can add a call or add tokens elsewhere, and the model may use turns fetching material it previously had inline. Compare both designs on your eval, and change `tools` between conversations.